Not every shift in a security control's result starts inside the organization. Anthropic sometimes changes a recommended value, and that alone can alter what a later request reports while the organization's own settings remain as they were. So when a review of admin changes turns up nothing, an updated recommendation is one possible explanation, and the arrival of an end date is another. Both apply to Security posture results read through the Compliance API.